Teams that want to plan, analyze and act on cloud commitments in plain language, with no dashboard to open, can do so through Claude once it is connected to their portfolio. That portfolio can span three clouds: AWS, Azure and Google Cloud. The connector that provides this link appears in the Claude marketplace on claude.com under the name Archera.